One customer can show up twice in a ranking, and customer concentration can look higher than it is, even when all revenue comes from a single system. The cause is a customer with sub-customers or jobs, for whom QuickBooks' sales-by-customer summary produces two equal-amount rows: a parent summary and a total. Its built-in top-customer list includes the pair. Dropping rows with a metadata type of total, ahead of any ranking or concentration calculation, fixes this. The behavior and the fix are described in the data-sources reference for growth-pulse, a skill in Anthropic's Small Business plugin.